A clock in the Claude Code status line, or git information that background subagents change while the main session sits idle, can go stale if the status line command runs only when events occur, which is the default. A timer fixes this by also running the command every N seconds, with `1` as the smallest allowed value. The timer is the optional `refreshInterval` field of `statusLine`:

```json
{"statusLine": {"type": "command", "command": "~/.claude/statusline.sh", "refreshInterval": 5}}
```